**Can I vary screenshot resolution mid-session in a Claude computer use driver, say smaller images for simple steps?**

Pick one size and hold it for the entire session. With the beta computer toolset in the Python and TypeScript SDKs, Claude's points are pixel positions in the screenshots that your driver returns, and the driver converts them to display pixels when the sizes differ. The chosen size should also share the display's aspect ratio. A 2560x1440 display, for instance, pairs with 1280x720 screenshots. Defining both as constants in your driver keeps this fixed, as in this Python snippet:

```python
SCREENSHOT_SIZE = (1280, 720)  # the size of every full screenshot the driver returns
DISPLAY_SIZE = (2560, 1440)
```

Your coordinate conversion functions can then read both sizes from these constants.